Pairing the nth result with the nth request can attach an answer to the wrong input, because a Claude API message batch returns its results in any order. The fix in the Claude PHP SDK starts at submission: each request gets its own ID, such as `'req-1'` or `'req-2'`. When `resultsStream()` yields an entry, the code looks up the original input by that ID, which it finds in `$entry->customID`.

```php
$titles = ['req-1' => 'Spring catalog', 'req-2' => 'Fall catalog'];

foreach ($client->messages->batches->resultsStream($batch->id) as $entry) {
    echo $titles[$entry->customID], ': ', $entry->result->type, "\n";
}
```